# Three Zoom Meeting SDK errors compared: two at compile time, one at run time

The Zoom plugin's Meeting SDK Linux reference (partner-built, in anthropics/knowledge-work-plugins) describes failures that look alike only in that they stop the app. Their causes sit in different places: the developer's class, the include list and the system's OpenSSL version.

| | Abstract class error | Undefined type error | Segmentation fault on AuthSDK |
|---|---|---|---|
| When | Compiling | Compiling | Running |
| Cause | A listener class leaves pure virtual methods unimplemented | Some SDK headers omit their own dependencies | OpenSSL version incompatibility |
| Fixed in | The listener class | The include order | System packages |

**Abstract class error.** The compiler message is "invalid new-expression of abstract class type". Event listener interfaces in the SDK have many pure virtual methods, and all of them need an implementation, even if the body is empty. The SDK header lists the full interface.

**Undefined type error.** Standard includes such as `<ctime>` and `<cstdint>` belong above the SDK headers. Related SDK headers follow in dependency order, so `meeting_audio_interface.h` is included earlier than `meeting_participants_ctrl_interface.h`.

**Segmentation fault.** The SDK requires OpenSSL 1.1.x. The Ubuntu fix is to download `libssl1.1_1.1.1f-1ubuntu2.20_amd64.deb` from security.ubuntu.com and install it:

```bash
sudo dpkg -i libssl1.1_1.1.1f-1ubuntu2.20_amd64.deb
```